Marcus builds client websites and hops between a desktop, a laptop and a phone. His habit is to reconnect by reflex whenever his Claude Code terminal reports a lost link, even when he caused the change himself on another device.

Remote Control, which connects claude.ai/code or the Claude app to a Claude Code session on his machine, states a reason when the connection fails in an interactive session. Three reasons mean the session changed elsewhere and deserve a read first:

- **Another connection took over this session**: another device or Claude Code session has it now. He runs `/remote-control` only to take it back.
- **This session was ended or archived from another device or app**: he runs `/remote-control` only if he wants the session back. Claude Code reopens an archived session.
- **The server no longer reports this session**: it may have been deleted from another device or app.